The status error classes have the same names in the Claude Python SDK, where they are in the `anthropic` package, and the TypeScript SDK, where they are properties of `Anthropic`.

| Class | HTTP status |
| --- | --- |
| `BadRequestError` | 400 |
| `AuthenticationError` | 401 |
| `PermissionDeniedError` | 403 |
| `NotFoundError` | 404 |
| `ConflictError` | 409 |
| `ContentTooLargeError` | 413 |
| `UnprocessableEntityError` | 422 |
| `RateLimitError` | 429 |
| `GatewayTimeoutError` | 504 |
| `OverloadedError` | 529 |

`InternalServerError` covers every 5xx, including 500, 504, and 529.